**Code review comments: pointing a TypeScript Claude Agent SDK harness at Claude Opus 5**

The pull request switches a repository assistant to Claude Opus 5. It keeps a pinned SDK version, enables subagents (helper agents that the main agent launches), and uses this custom system prompt:

```text
You are a repository assistant. Answer questions about the codebase and make the edits that the user requests.
```

**Comment 1: nothing governs delegation.** Claude Opus 5 hands work to subagents more readily than prior models. That pays off for sizeable, genuinely independent tracks of work, but on small tasks it multiplies cost and time. This harness needs explicit guidance on when to delegate, or deterministic caps on how many agents can launch.

**Comment 2: the built-in instruction does not apply here.** On Claude Opus 5, Claude Code supplies its own delegation instruction only with the `claude_code` system prompt preset. A custom prompt does not get it, and neither does an omitted one. Please append your own:

```text
Delegate to a subagent only for large tasks that are genuinely independent and parallelizable, such as a wide multi-file investigation. Do not delegate work you can finish yourself in a handful of tool calls, and do not use subagents to verify or double-check your own work. If one subagent can complete the task, use one rather than several, and keep spawn counts low.
```

**Comment 3: hard caps are available.** The deterministic limits are the environment variables `CLAUDE_CODE_MAX_SUBAGENT_SPAWN_DEPTH` and `CLAUDE_CODE_MAX_CONCURRENT_SUBAGENTS`, plus the SDK option `max_budget_usd`, which TypeScript spells `maxBudgetUsd`.

**Comment 4: update before switching.** Older versions of Claude Code do not have these caps. Update Claude Code and the pinned SDK before the harness points at Claude Opus 5.